`POST /v1/memory_stores/{memory_store_id}/memories` is the Create a Memory endpoint of the Claude API's beta memory store feature. It adds a new memory, which is a text document stored at a path, to a memory store that already exists. The endpoint has one path parameter, `memory_store_id`, a string that holds the ID of the target store. Store IDs take the form `memstore_...`. On success the response is the newly created memory object.